A backend developer, Keiko, wrote a script that lists newly added notification targets in her company's Claude Platform organization. Every row in the address column comes out blank, and she assumes her parser is broken.

Her parser is fine. The script reads `platform_webhook_endpoint_created` activities from the Claude Compliance API feed, `GET /v1/compliance/activities`, and each one records that a webhook endpoint was created. Its `url` field is always empty, because the endpoint's destination URL is not recorded. An excerpt:

```json
{
  "type": "platform_webhook_endpoint_created",
  "url": "",
  "webhook_endpoint_id": "wep_01HX..."
}
```

Keiko should drop the address column and key her rows on `webhook_endpoint_id`, the tagged endpoint ID such as "wep_01HX...". That field is the way to identify which endpoint the activity is about.